An accountant named Priya has moved from the finance team to the legal team, and the IT administrator at her company, a Claude Enterprise organization, wants a script to take her out of the finance group. The Claude API's Remove RBAC Group Member endpoint does this job. It removes one User from one RBAC Group, and it is called with the DELETE method:

```
DELETE /v1/organizations/rbac_groups/{rbac_group_id}/members/{user_id}
```

The administrator puts the finance group's ID in place of `{rbac_group_id}` and Priya's user ID in place of `{user_id}`. One exception applies: if an identity provider provisioned the finance group, giving it source type `"scim"`, its membership cannot be changed through the API. The RBAC Groups API, which includes this endpoint, is open only to Claude Enterprise organizations.